Connecting an Azure subscription, an AWS account, or a Google Cloud project to your Anthropic organization takes work in two places. Someone who administers the cloud account carries out a brief setup there, while the rest happens on Anthropic's side. Customers can't undo the connection on their own once it exists. The Anthropic side of this work is done at portal.anthropic.com, the Verification Portal, and the outcome is called a linked cloud account.